**Questions and Answers: Prompts and Quality Checks in the Langfuse Plugin**

*What does the plugin do with prompts that are already in a codebase?*

The Langfuse plugin for Claude Code has a prompt migration skill for this case. It inventories the prompts found in the codebase and moves them to Langfuse, the open-source LLM engineering platform. The move comes with versioning and labeling.

*Can quality be checked automatically when code changes?*

Yes. The plugin supports CI/CD gating, which places a check in a continuous integration and delivery pipeline. It does this via a GitHub Action named `langfuse/experiment-action`, which runs automated quality checks on pull requests.

*Is there material for evaluation work?*

The plugin's marketplace listing on claude.com names two references among its key capabilities: one for error analysis and one for LLM judge calibration. An LLM judge is a language model that grades outputs.

*Where does the plugin get its information about Langfuse?*

It fetches the latest Langfuse docs, and it does so automatically.

*How does it work with a user's own Langfuse instance?*

Interaction with the instance goes through `langfuse-cli`, the Langfuse command-line tool.